**Q: For early finishers, is it enough if the lesson plan describes an extra activity and I explain it aloud?**

No. In the science reference of Anthropic's `k12-lesson-differentiation` skill, an anchor activity that exists only as a plan description counts as a failure. The anchor activity is a standard-aligned extension for early finishers. It is written student-facing, stored in `shared.anchor_activity`, and placed at the end of the lesson plan and on all three worksheets. It cannot be busywork: it must require the lesson's foregrounded SEP, the science practice the lesson centers on, such as "Constructing Explanations."